**`CLAUDE_SDK_CAN_USE_TOOL_SHADOWED` caused by `allowedTools` entries**

When the TypeScript Claude Agent SDK's `CLAUDE_SDK_CAN_USE_TOOL_SHADOWED` warning lists items after `canUseTool will not be invoked for:`, each item is an `allowedTools` entry consisting of only a tool name, such as `"Read"`. Removing every listed entry from `allowedTools` clears the warning. In `default` mode, calls that need approval then reach the `canUseTool` callback, unless another allow rule matches them.